**Help! I arrowed onto a chart in Claude Docs, started typing, and the chart vanished.**

Press Cmd+Z on Mac or Ctrl+Z on Windows to bring it back. In Claude Docs, moving the cursor onto an image, video, or chart with the arrow keys selects it as one object, and typing while an object is selected replaces it.

That selection is also how you reach the object's buttons by keyboard. With the image, video, or chart selected, Cmd+F6 (Ctrl+F6 on Windows) moves to its buttons, and Escape goes back to the text.